A request for 90 days of activity from Claude for Government comes back successful but contains nothing older than 30 days. No failure signals that the earlier events were left out, so a successful response does not show that the whole requested range was covered. This 30-day window was introduced in release 2026.10.14.1 as a change to the Compliance API.